Code review at a parking-garage startup has slowed down. A fix for a wrong gate counter, written by Claude Opus 4.5, also renamed nearby functions and annotated code that the bug never touched.

Claude Opus 4.5 and Claude Opus 4.6 tend to overengineer, and two rules from Anthropic's sample prompt against overengineering target these extras. The scope rule limits what gets changed, and the documentation rule limits what gets annotated:

```text
- Scope: Don't add features, refactor code, or make "improvements" beyond what was
asked. A bug fix doesn't need surrounding code cleaned up. A simple feature doesn't need
extra configurability.

- Documentation: Don't add docstrings, comments, or type annotations to code you didn't
change. Only add comments where the logic isn't self-evident.
```

Added to the agent's prompt, these lines ask Claude to repair the counter and leave its neighbors alone. Comments are still permitted where the logic needs explaining, such as an unusual rule for overnight entries.